An agent that builds a feature shouldn't be the one that grades it. To keep the two roles apart, the anthropics/cwc-long-running-agents repository hands grading to a second agent whose context window holds nothing from the build and which lacks the Write and Edit tools. Once a feature is finished, a person or a wrapper script calls this reviewer, which examines the diff and screenshots and answers with specific findings under a verdict of `PASS` or `NEEDS_WORK`. The repository calls this primitive the fresh-context evaluator and ships it as the subagent file `agents/evaluator.md`.